A developer at a ticketing startup pointed her nightly email-classification job at a service account that holds the `admin` role. She later adds a step that lists organization members, expects it to work, and gets HTTP 403.

The explanation lies in how Workload Identity Federation computes permissions when it exchanges an identity provider's JWT for an Anthropic token. The federation rule's `oauth_scope` is a ceiling that the minted token can never exceed. Effective permissions are the intersection of the rule's scope and the target service account's role.

Her rule has `workspace:developer`. Paired with an `admin` service account, it yields Claude API access in the rule's workspace only, because the scope caps the token below the role. Listing members belongs to the Admin API, which requires a rule with `org:admin` targeting an `admin` service account.